**Scheduling notes: when to call the legacy Admin API reports**

A Claude Console organization that polls `GET /v1/organizations/usage_report/messages` and `GET /v1/organizations/cost_report` should fit its schedule to when each report has something new.

**Token counts during the day.** With `bucket_width=1h` or `1m`, the usage report runs about 30 minutes behind, and a bucket is visible only after it closes. A call at 10:10 UTC can't include the 10:00 to 11:00 bucket. Choosing `1d` hides the current day entirely, because the data then ends at the last UTC midnight.

**How often.** Hold repeated polling to roughly once a minute. Fetching the successive pages of a single read is allowed to go faster.

**How much per call.** `limit` on these reports is measured in buckets. Unset, it gives 60 minute buckets, 24 hour buckets or 7 day buckets. The ceilings are 1,440, 168 and 31 respectively, so a full day of minutes fits one page only when `limit` is raised to 1,440. Otherwise, continue with `next_page` until `has_more` is no longer true.

**Dollars.** `cost_report` is a daily report that also ends at the last UTC midnight, so calling it more often reveals nothing about today. For spend on the current day, schedule a call to the beta `GET /v1/organizations/analytics/cost`, the one place it appears. Label the figure with the response's `data_refreshed_at`, the point where complete data ends.